An ambulatory visit is classed in FHIR R4 with a plain Coding, meaning an object whose `system`, `code` and `display` are not wrapped in a CodeableConcept:

```json
"class": {"system": "http://terminology.hl7.org/CodeSystem/v3-ActCode", "code": "AMB", "display": "ambulatory"}
```

This is the `class` element of the Encounter resource as shown by the `fhir-developer` skill in Anthropic's Claude for Healthcare plugin. The skill's resource examples reference names `class` and `status` as the two elements an Encounter must carry. It gives `subject` and `period` a cardinality of 0..1, so both can be left out.